**The proxy in front of the Claude API accepts keys only in `X-Api-Key`. What do I change so `ant` works through it?**

By default the `ant` CLI puts your API key in the `Authorization` header, so two changes are needed. Add an `X-Api-Key: <key>` line to the `ANTHROPIC_CUSTOM_HEADERS` environment variable, and unset `ANTHROPIC_API_KEY` and `ANTHROPIC_AUTH_TOKEN` so the CLI doesn't also send `Authorization`:

```bash
unset ANTHROPIC_API_KEY ANTHROPIC_AUTH_TOKEN
ANTHROPIC_CUSTOM_HEADERS="X-Api-Key: <key>" ant models list
```

The variable requires the latest version of `ant` and is ignored on Claude Models on Google Cloud (Anthropic managed). With `--profile`, requests ignore an `X-Api-Key` or `Authorization` line in this variable unless you pipe a key or token to the command.